**How do I pull a list of who in my company has signed up for Claude Academy courses?**

Use the Admin API endpoint for Claude Academy enrollments:

```
GET /v1/organizations/academy/enrollments
```

An enrollment is the record of one member signing up for one course. Every parameter on this endpoint is optional, so the bare request is valid, and you add sorting, page size or time filters only when you need them.

The results have two boundaries. They cover current members only, and they include only enrollments that count toward your organization. A course that a member enrolled in while signed in to a personal account counts toward that personal account until the member moves it to your organization.